# Briefing: lists and limits on a Bedrock agent in Terraform

**Subject.** The optional arguments of `anthropic_beta_bedrock_agent`, the resource in the Anthropic Terraform provider that manages a Claude Managed Agents agent on Amazon Bedrock.

**Caps.**

| Argument | Holds | Maximum |
|---|---|---|
| `tools` | Tool configurations | 256 |
| `mcp_servers` | MCP servers the agent connects to | 20 |
| `skills` | Folders of skills | 20 |
| `metadata` | Key-value pairs | 16 |

Each `metadata` key may run to 64 characters and each value to 512.

**A dependency between two lists.** Listing a server in `mcp_servers` is not enough. An `mcp_toolset` in `tools` must reference it, or the server is rejected. Server names have to be unique within the array.

**A platform gap.** Amazon Bedrock supports neither `web_fetch` nor `web_search`. Naming one of them in a `configs` entry of `tools` produces a 400 error.

**Header values.** The `betas` list adds values to the `anthropic-beta` header. `managed-agents-2026-04-01` is sent in every case, and the provider's `betas` are sent as well. A change confined to this list is applied in place. If the API no longer accepts a listed value, the remedy is to correct the list and run `terraform apply -refresh=false`.

**Text fields.** `system` sets the agent's system prompt, and `description` explains what the agent does.

**Syntax.**

```terraform
description = "A general-purpose starter agent."
metadata    = { foo = "bar" }
skills      = [{ sandbox_path = { path = "/workspace/skills" } }]
tools       = [{ agent_toolset_20260401 = {} }]
```